The Claude Cookbooks `add-registry` command, which adds notebooks to `registry.yaml`, tells Claude how to write an entry's `title` and `description`. For the `title`, Claude extracts the notebook's first heading or creates a concise, descriptive title. For the `description`, it writes a brief summary of 1-2 sentences on what the notebook teaches. The style guidelines put the description at about 15-20 words, focused on what the user will learn or build.